`defer_loading`, combined with tool search on the Claude API, holds a tool's definition back until Claude needs it. Anthropic marked an issue-triage agent's extra tools this way on an earlier model and saw the run cost stay flat regardless of catalog size, at $0.56 with as many as 502 tools. Not every tool should be deferred. Leave the 3 to 5 tools that the agent uses most loaded, which lets Claude call them directly with no search step first.